**Which role name goes in `store.migrate_grant_to` for self-hosted Claude Managed Agents: the one that migrates, I presume?**

The other one. Put in the database role that your servers use. The setting exists for PostgreSQL deployments where a different role runs the server's `migrate` command, and with it each migration grants the servers' role the privileges that it needs. Suppose the servers connect as `cma_app` and another role migrates:

```yaml
store:
  backend: postgres
  migrate_grant_to: cma_app
```

The setting has no default, its environment variable is `CMA_STORE__MIGRATE_GRANT_TO`, and it applies only with `store.backend: postgres`. Kubernetes is the exception: there you set the Helm chart's `migrate.grantTo` value instead.